**New laptop. My Claude Code settings name a marketplace and some enabled plugins, but none of it has been downloaded yet. What happens on first launch?**

The session starts from what's on disk, since plugin loading at startup doesn't use the network. Afterwards, Claude Code checks your declared marketplaces in the background. When settings declare a marketplace that has no record in `known_marketplaces.json` (the per-user list of fetched marketplaces under `~/.claude/plugins/`), Claude Code clones it and can download the enabled plugins that aren't in the cache yet. If the session is interactive, Claude Code follows that with a plugin reload. Should the `/plugin` **Errors** tab show `Plugin "<name>" not cached at <path>`, that plugin's files aren't cached.